Priya, a backend developer at a logistics company, has been told that her team will use Claude through Amazon Bedrock for a tool that summarizes shipment notes. She has spent the morning with several browser tabs open, unsure which site she is supposed to open first, and she has started asking colleagues whether anyone knows where setup begins.

Her starting point is the Amazon Bedrock console. Anyone who wants to get started with Claude in Amazon Bedrock begins by visiting that console. It fits Priya's situation because her team has chosen Bedrock as its route to Claude, and the Bedrock console is where that route opens. Her first concrete step is to go to the Amazon Bedrock console, which is also the place where she requests access to Claude models.